**Q: Where do I look up what Claude costs on Amazon Bedrock?**

Go to the Amazon Bedrock pricing page, which AWS publishes at https://aws.amazon.com/bedrock/pricing/. That is the Bedrock pricing link Anthropic gives developers who call Claude through Bedrock's `bedrock-runtime` endpoint, the one that serves the `InvokeModel` and `Converse` APIs.

Two other references sit alongside it. AWS keeps a Bedrock pricing guide in its user guide at https://docs.aws.amazon.com/bedrock/latest/userguide/bedrock-pricing.html, and Anthropic covers its own details under "Cloud platform pricing" in the Claude Platform documentation. If you only want the Bedrock pricing page itself, the first URL is the one to open.